Claude's Python and TypeScript SDKs ship a browser toolset class, which is in beta. It is a recommended place to begin with the browser use tool, the Claude Platform feature that lets Claude navigate, read, and interact with webpages in a browser your application runs. A partner's integration is the other suggested starting point. Developers who prefer to process the tool calls in their own code remain free to do so.